Preparing a meetup talk about his garden-planner side project, a developer wants one accurate slide on where Claude's shell commands run and how the feature is classed for data retention. His draft says only "eligible, no conditions," which leaves out a caveat.

The feature is the bash tool on Claude Platform (current version `bash_20250124`). It is eligible for zero data retention, abbreviated ZDR, but restrictions apply to Covered Models. The slide needs both halves of that statement.

As for location, the bash tool is a client-side tool that runs in the developer's own environment. Claude requests a command in a `tool_use` block, and his application executes it in a bash session that it owns, then sends the output to Claude in a `tool_result` block. His corrected slide reads: ZDR eligible, with restrictions for Covered Models, and executed client-side.